**Blast Radius: which folder it measures**

Blast Radius is a Claude Code mod that works out what a risky shell command would touch before letting it run. It follows `cd`, `pushd`, `popd` and `git -C` when they appear on the same command line, and otherwise starts from the session's working folder. Two cases can't be measured: `cd -` and a folder that doesn't exist. The pane states this and still holds the command for a Proceed or Cancel answer.